**Q: How are the tinyshop rules organized?**

The tinyshop sample shop, part of the `pr_review` example data in Anthropic's claude-cookbooks repository, has a `RULES.md` file with 35 numbered rules under nine headings. The numbering runs straight through the file:

- Who may do what: rules 1 and 2
- Orders: rules 3 to 6
- Money: rules 7 to 13
- Stock: rules 14 to 16
- Shipping: rules 17 to 20
- Messages: rules 21 to 23
- Reports and files: rules 24 to 27
- API: rule 28
- The web page: rules 29 to 35

Money and the web page are the largest groups, with seven rules each, while the API heading holds a single rule about status codes.